**Briefing: Zoom Contact Center Scopes That Cover Several Endpoints**

Subject: shared scopes in the granular OAuth scopes reference of the Zoom plugin for Claude (partner-built, in Anthropic's knowledge-work-plugins repository). A granular scope is the permission string that the reference lists against an API endpoint. Some scopes appear against a single endpoint, while the ones below recur.

**Recordings.** According to the reference, one scope, `contact_center:delete:recording:admin`, is listed for all four delete endpoints: Delete a recording, Delete engagement recordings, Delete queue recordings and Delete a user's recordings.

**Legacy Reports.** Four endpoints share `contact_center:read:agent_report:admin`. They are List historical queue's agents reports, List agent leg reports, List agent's time sheet reports and List historical agent reports by queue.

**Roles.** Two scopes each serve a pair of endpoints. Create a role and Duplicate a role both use `contact_center:write:role:admin`. Delete a role and Delete role privileges both use `contact_center:delete:role:admin`. Three other role endpoints have a scope apiece: `contact_center:read:role:admin` for Get a role, `contact_center:update:role:admin` for Update a role, and `contact_center:read:list_roles:admin` for List roles.

**Routing Profiles.** The read scope does double duty, covering both get and list. Get a consumer routing profile and List consumer routing profiles use `contact_center:read:consumer_routing_profile:admin`, and the two matching agent endpoints use `contact_center:read:agent_routing_profile:admin`. The sharing stops at the profile type: the reference keeps `consumer_routing_profile` and `agent_routing_profile` apart, and gives each its own read, write, update and delete `:admin` scopes.

**Point of contrast.** Roles separate get from list with two scopes, whereas routing profiles combine them in one.